"The app," in the context of evaluating a Claude-powered application, has a narrow meaning: it is the entry point of the flow being measured. A flow is one use-case or feature, and its entry point is the function, endpoint or script that accepts a user input and produces the output that matters. The eval builder and the app's owner should confirm that they mean the same entry point before construction begins.